An esports tournament bot on `claude-opus-5-6` posts to the organizers' channel whenever bracket seeding begins. It copies the first `text` block of Claude's response, and on some runs it crashes because the block it expects isn't there.

Seeding runs through async tools on the Claude Messages API: the bot answers the call with a `tool_result` whose `status` is `"running"`, and Claude calls the declared `wait` tool when it has nothing else to do or say until a result arrives. What Claude writes before that `wait` call doesn't always reach the application as a `text` block, so the code can't depend on finding one.

The bot should treat the `text` block as optional and still process the `tool_use` block for `wait`. Because the application runs the work and tracks the running calls, it can post its own "seeding in progress" notice from that record.